**I cache Claude file IDs in my Go app's database and reuse them for weeks. Some of those uploads had an expiry. I assume Claude just skips a file that has lapsed and answers anyway?**

It doesn't work that way. A Claude API message request that references an expired Files API file fails, so a cached ID stops being usable once its file expires.

In the Go SDK, the expiry comes from `ExpiresInSeconds` on `anthropic.FileUploadParams`, and it can't be changed after the upload. The metadata returned by `client.Files.Upload` includes `ExpiresAt` next to `ID`, so store both and compare `ExpiresAt` with the current time before reusing an ID. The zero `time.Time` there means that the file has no expiry. `client.Files` with no beta header requires SDK 1.65.0 or later.